An IT lead at an agricultural research institute is scheduling a cleanup of forty laptops and drafting the email that goes to staff the week before. She wants the instructions in the right order.

The laptops ran the Claude Science desktop app, which has closed because Claude Science is now in Claude. A wipe of its folders also removes the work a member could otherwise add to Claude, so her email should ask each person to do two things first:

1. Add their work to Claude at claude.ai/move-claude-science.
2. Copy any other files they need out of the data folder.

The email should also explain what follows a wipe. A member who was signed out signs in again, and anyone whose custom connectors or saved keys were deleted or left unreadable sets those up again.